`client.messages.count_tokens()` is the single Claude API call that performs token counting. You pass it the same `model` and `messages` as the request you plan to send, and it returns the number of input tokens in that request. In Python, where `messages` holds the planned request:

```python
count = client.messages.count_tokens(model="claude-opus-5-5", messages=messages)
```

The number is in `count.input_tokens`. A PDF-summarizing app, for example, would count the user's PDF together with the line "Please summarize this document."